Configuration Portability and Deployment is a scope area of the MCP Enterprise Interest Group, a Model Context Protocol (MCP) community Interest Group of enterprise practitioners. Discussion in this area covers three subjects: the challenges of deploying MCP servers across heterogeneous client environments, multi-tenant configuration patterns, and enterprise-scale rollout practices.